**What does the token on a mounted GitHub repo in Claude Managed Agents get used for, and will I see it again when I read the session back?**

The `authorization_token` field of a `github_repository` resource holds a GitHub token that serves two operations: cloning the repository into the session sandbox, and pushing to it. You won't see it again, because Claude Managed Agents (beta) does not echo the token in API responses.

The field is optional. Java and PHP call it `authorizationToken`, while C# and Go use `AuthorizationToken`. In Python, the resource looks like this:

```python
{
    "type": "github_repository",
    "url": "https://github.com/org/repo",
    "authorization_token": "ghp_your_github_token",
}
```